Last week's timings for the current setup sit in a file, so the developer of a family-history record summarizer plans to save money by running only the new candidates today and comparing against that file. A measured latency search on the Claude API does not compare that way.

Its unit of testing is the pass. A pass runs a set of configurations (each one a choice of model, effort and thinking) over the same tasks, interleaved, and the baseline, meaning the current setup, is always among them. So today's pass includes the current setup again, and the candidates are mixed in with it task by task, not run as separate blocks.

A full pass covers the whole eval, less any tasks that were set aside. If the eval holds 120 parish-record tasks and 20 were set aside, a full pass runs the other 100.